A site reliability engineer named Tomás is reviewing the Vercel self-hosted sandbox quickstart in Anthropic's `claude-quickstarts` repository before his team adopts it. His question is about malformed jobs: if one entry in the queue is malformed or belongs somewhere else, do the sessions behind it stall?

They do not. In this quickstart the self-hosted environment acts as a work queue, and the Vercel Function `api/webhook.ts` drains it whenever a `session.status_run_started` webhook arrives. While draining, the function skips any work item whose environment is wrong or whose ID shape is wrong. A bad work item is logged and skipped, which keeps it from wedging the rest of the queue. Tomás can read the function's log output with the Vercel CLI:

```sh
vercel logs <project>.vercel.app
```